# Q&A: The Meeting SDK Unreal Preflight Runbook in the Zoom Plugin

These questions concern the Meeting SDK Unreal 5-Minute Preflight Runbook, a file in the partner-built Zoom plugin in Anthropic's knowledge-work-plugins repository on GitHub. The Zoom plugin is a Claude plugin for planning, building and debugging Zoom integrations.

**Q: I found a RUNBOOK.md inside the Zoom plugin's Unreal folder. Is that a required skill file, and is it where the skill starts?**

No on both counts. The Meeting SDK Unreal 5-Minute Preflight Runbook lives at `skills/meeting-sdk/unreal/RUNBOOK.md` in the partner-built Zoom plugin of Anthropic's knowledge-work-plugins repository. It describes itself as an operational convention that is recommended, not a required skill file. The skill's entrypoint is `SKILL.md`. The runbook's purpose is narrower: it is a short set of checks to work through before deep debugging of a Zoom Meeting SDK integration in Unreal. Its opening instruction is "Use this before deep debugging."

**Q: Can I take Zoom SDK and API names as fixed once I've learned them, or do I need to look them up again before shipping an Unreal build?**

Look them up again. The Zoom plugin's Meeting SDK Unreal runbook warns that SDK and API names can drift by version, and it says to validate current names against the docs or raw-docs before release. The official docs it lists are https://developers.zoom.us/docs/meeting-sdk/unreal/ and https://marketplacefront.zoom.us/sdk/meeting/unreal/MSDKUnrealSDKreferencedocs.html. The raw docs in the repo are at these paths:

```
raw-docs/developers.zoom.us/docs/meeting-sdk/unreal/
raw-docs/marketplacefront.zoom.us/sdk/meeting-sdk/unreal/
```

A name that was correct for one SDK version may differ in another, so the check belongs before release.

**Q: I'm new to this and pretty excited to build my own meeting interface in Unreal. What should I settle first, and can I go straight to the custom look?**

Start by confirming the integration surface, which is step one in the Zoom plugin's Meeting SDK Unreal runbook. Make sure you are on a Meeting SDK embed path for Unreal and not relying only on a REST `join_url`. Then hold off on the custom interface. The runbook advises choosing the default/full UI first and moving to a custom UI after join and start are stable. It also notes that the wrapper platforms Web, React Native and Electron require extra runtime and bridge checks.

**Q: Credentials for Zoom Meeting SDK in Unreal: what's the list?**

The Zoom plugin's Unreal runbook names three groups to confirm. First come the Meeting SDK app credentials, which are a Client ID and Secret. Second is the Meeting SDK signature/JWT, which is generated on the backend. Third are the meeting identifiers, `meetingNumber` and the password, along with a ZAK for host start flows when needed. The ZAK is therefore a conditional item tied to starting a meeting as host, not something the runbook lists for every join.

**Q: My understanding is that event handlers get registered right at initialization, before authentication and before joining. Does that match the recommended order for the Zoom Meeting SDK in Unreal?**

Yes, that matches. The Zoom plugin's Meeting SDK Unreal runbook gives a four-step lifecycle order, and handler registration is part of the first step:

1. Initialize the SDK and register event handlers.
2. Authenticate the SDK session/token.
3. Join or start the meeting or webinar with role-appropriate credentials.
4. Handle in-meeting events and network/media state updates.

Authentication sits between initialization and the join or start, so an integration that tries to join before the SDK session is authenticated is out of order by this list.

**Q: I've shipped a few real-time apps. What does the Zoom plugin's Unreal runbook want me to verify about how I handle meeting events and state?**

Three things. The Meeting SDK Unreal runbook says to correlate meeting and session state changes with participant identity and role, so a change is tied to who the participant is and what role they hold. It says to handle reconnect and waiting-room transitions explicitly. And it says to keep callback, promise and event handlers idempotent, meaning that running a handler again has no additional effect. The stated reason for idempotent handlers is to avoid duplicate actions.

**Q: Once the user leaves the Zoom meeting in my Unreal app, cleanup is finished, right? And upgrades can happen whenever I like?**

Leaving is only part of it. The Zoom plugin's Meeting SDK Unreal runbook says to leave the meeting and also release SDK resources cleanly. It adds that listeners and subscriptions should be removed during component or app teardown. Upgrade timing needs a check too: the runbook says to re-check quarterly version enforcement windows before release updates. All three items appear under the step it calls "Confirm Cleanup + Upgrade Posture," the fifth in its preflight list.

**Q: I have five minutes before I dive into logs. Is there a fast way to tell whether my Zoom meeting integration in Unreal is basically healthy?**

The Zoom plugin's Meeting SDK Unreal runbook offers three quick probes, short checks of basic behavior. Verify that init/auth, meaning SDK initialization and authentication, succeeds before any join or start attempt. Verify that the join/start flow completes once on the target platform without stale state. Finally, verify that the core media controls, which are audio, video and share, respond to expected events. These probes belong to the preflight work that the runbook recommends doing before deep debugging.

**Q: Getting a 401 from the Zoom Meeting SDK in Unreal. Where do I look?**

The fast decision tree in the Zoom plugin's Meeting SDK Unreal runbook, a short map from symptoms to likely causes, groups 401 errors with signature errors. It points to three suspects: the backend signature claims, time skew, and a mismatch in app credentials. In practice, check the claims in the Meeting SDK signature/JWT that your backend generates, check for clock differences, and confirm that the Meeting SDK app's Client ID and Secret are the matching ones.

**Q: The Zoom interface shows up fine in my Unreal project, but it never gets into the meeting. I suspect I'm passing bad join details. Is that a reasonable guess?**

It is, and the Zoom plugin's Meeting SDK Unreal runbook agrees. Its fast decision tree maps the symptom "UI loads but cannot join" to a wrong role, ZAK or password field, or to invalid meeting data. Review the role you are joining with, the password, and the ZAK, which the runbook lists for host start flows when needed. Then confirm that the meeting data itself is valid, including identifiers such as `meetingNumber`.

**Q: This one is driving me a little crazy. Events from the Zoom Meeting SDK in my Unreal app behave randomly, and I can't see a pattern. Any idea what usually causes that?**

Look at your listeners. In the fast decision tree of the Zoom plugin's Meeting SDK Unreal runbook, random event behavior points to listeners that were attached multiple times or detached too early. Trace where each listener is added and where it is removed. The same runbook places handler registration in the SDK initialization step and listener removal in component or app teardown, and it recommends idempotent handlers to avoid duplicate actions, so those are useful reference points for the review.